**`idle` and `running` side by side**

`idle` and `running` are two statuses of a Claude Managed Agents session (beta). `idle` indicates that the agent is waiting for input, and input here covers both user messages and tool confirmations. It is also where a session begins if it was created with no `initial_events`. `running` indicates active execution by the agent, though a session with async tools can remain `running` while the agent only waits.